A developer at a publishing house is writing a nightly job that copies the company's custom roles from its Claude Enterprise organization into the staff directory. She has asked around for an admin key starting with `sk-ant-admin`, and she is about to file a ticket for one.

That is the wrong credential for the job. Claude Enterprise organizations call the Claude Enterprise Analytics API, the RBAC (role-based access control) groups and roles endpoints, and the spend limits endpoints with a scoped key. The organization's primary owner creates that key in claude.ai and gives it the scopes that match the endpoints it will call.

Her job reads custom roles, and custom-role reads use the `read:members` scope. The request should go to the primary owner, asking for a key with `read:members`. In current Anthropic SDK releases, the roles endpoints are under `client.beta.organization.rbac_roles`.